**Q: I think the code-review plugin's `/code-review` skips draft pull requests. Am I right, and does it skip anything else?**

You're right. In Anthropic's anthropics/claude-plugins-official repository, the first step of `/code-review` launches a haiku agent to decide whether the review should go ahead. The command stops if the pull request is closed, if it is a draft, if it needs no code review (such as an automated PR or a trivial change that is obviously correct), or if Claude has already commented on it. That last condition is checked by looking for comments left by Claude with:

```
gh pr view <PR> --comments
```

Any one of the four conditions ends the run. Authorship by Claude is not one of them: the command notes that pull requests generated by Claude should still be reviewed.